**Q: My understanding is that a cloud environment's network policy in `anthropic_beta_environment` comes in just two flavors, limited and unrestricted, and the unrestricted one has nothing to read underneath it. Have I got that straight?**

Yes on both counts. In the Anthropic Terraform provider's `anthropic_beta_environment` data source, `config.cloud.networking` is the network configuration policy, and it has two network policy types: `limited` and `unrestricted`. Both are read-only. The nested schema for `config.cloud.networking.unrestricted` lists no attributes. The `limited` type is the one with detail, since `config.cloud.networking.limited` contains `allowed_hosts`, `allow_mcp_servers` and `allow_package_managers`.